**Do examples in a prompt affect Claude's thinking, or only its final answer?**

*New to this. If I paste a few solved problems into my prompt, does that change how Claude works things out?*

Yes. On current Claude models (Claude 4.6 and later, and Claude Haiku 4.5), worked examples shape how Claude approaches similar problems in its own thinking blocks, the content blocks that carry its reasoning. Supplying several examples in one prompt is called multishot prompting. Give each example three parts: the problem, the method to apply, and the expected answer. For instance:

```text
Problem: A $40 item is discounted by 25 percent. What is the price?
Method: Multiply the original price by one minus the discount rate.
Expected answer: $30
```

Write your other examples in the same problem, method and answer form.